**What the meta-summarization example produced**

The meta-summarization example in the Claude Cookbook guide "Summarization with Claude" (August 7, 2024) concatenates three subleases, summarizes chunks with `claude-haiku-5-5` and merges them with `claude-sonnet-5-5`. The output shown gave some values as ranges: approximately 15,000-25,000 square feet of office and laboratory space, and a security deposit of $450,000-$787,500. It also placed several companies in one role, naming both NanoSphere Solutions, Inc. and Quantum Dynamics, LLC as sublessee.